**Q: Say something goes wrong at our site and it qualifies as an unanticipated problem. If our protocol came out of Anthropic's clinical-trial-protocol skill, what are we supposed to write down about it?**

The clinical-trial-protocol skill in the anthropics/healthcare repository specifies five items for documenting an unanticipated problem:

- a description of the problem
- an analysis of how it meets the unanticipated-problem criteria
- the actions taken to prevent recurrence
- the impact on the research and on participants
- any protocol amendments or corrective actions implemented

The analysis refers to the skill's three criteria, all of which must be met: the event is unexpected, it is related or possibly related to participation, and it suggests greater risk of harm than previously known or recognized.